A conference speaker has been working with Claude on her keynote deck all afternoon: outline, then slides, then round after round of revisions. Fearing the chat will fill up, she has started writing her own recap so she can open a new chat and paste it in.

Claude for PowerPoint, the add-in for Pro, Max, Team and Enterprise plans, handles long sessions on her behalf. Its auto-compaction feature automatically compacts longer conversations into new conversations so that they avoid running out of context. As a result, a single conversation can span an entire workflow, from first outline to last edit, and she can drop the manual recap. Compaction deals with conversation length only. Her work in the add-in is still tied to her Claude account and subject to the same usage limits.